**I'm a Claude Enterprise admin and want to pull our Claude Academy enrollments over the API. I assumed any of our API keys would do. Is that right, and how do I send it?**

Not just any key. List Academy Enrollments (`GET /v1/organizations/academy/enrollments`, in the beta part of the Claude API) accepts an Admin API key that carries the `read:academy` scope. Send that key as a bearer token in the `Authorization` header:

```bash
curl https://api.anthropic.com/v1/organizations/academy/enrollments \
    -H 'anthropic-version: 2026-10-21' \
    -H "Authorization: Bearer $ANTHROPIC_API_KEY"
```

Set the `ANTHROPIC_API_KEY` environment variable to the Admin API key before running this. Your organization type matters as well: the endpoint serves Claude Enterprise organizations only, and it is unavailable to Claude Platform (Claude Console) organizations and to organizations with HIPAA readiness enabled.